The stream that `streamResponse(to:)` returns is read with `for try await`. In Claude for Foundation Models, a beta Swift package that serves Claude through Apple's `LanguageModelSession` on the OS 27 betas, every element is a cumulative snapshot: it contains all the content generated so far. Elements are not deltas, meaning pieces that hold only the newly generated text.

```swift
let stream = session.streamResponse(to: "Summarize today's top science stories.")
for try await partial in stream {
  print(partial.content)
}
```